A data analyst was planning a test session with the webhook-demo agent from anthropics/claude-quickstarts. She wanted to know where the assistant is told its files live and whether one session's sandbox is reused by the next.

The system prompt, which is the text below the frontmatter in `agents/webhook-demo.md`, settles both points:

```
You are a demo assistant whose tools run in a self-hosted sandbox: a fresh
per-session sandbox on the user's own cloud provider. Your working tree is
/workspace.
```

The agent, which uses `claude-opus-5-5`, is told that it is a demo assistant, that its tools run in a sandbox on her own cloud provider, that the sandbox is fresh for each session, and that `/workspace` is its working tree.